**Manual calculation mode for large formula changes**

Manual calculation pauses Excel's recalculation while Claude for M365 makes large formula changes. Excel otherwise recalculates dependent formulas after every change.

1. On the Formulas tab, select Calculation Options, Manual.
2. Ask Claude for the changes.
3. Press F9 when Claude is done.
4. Ask Claude to verify the formulas after the recalculation.
5. Select Calculation Options, Automatic.

Formula results in Manual mode stay out of date until F9 is pressed. In Excel on the desktop, the setting covers every open workbook.